**The lock icon on a connector tool**

A lock icon on a connector tool in a Claude Enterprise organization doesn't mean the tool is unavailable. The member can still use it, but Claude requests confirmation ahead of every call, both in chats and in tasks that member starts. The personal approval choices shrink to "Needs approval" and "Blocked." For a Custom-role member, these signs show that the organization-wide tool policy or the member's role grants have capped the tool at "Always ask."